**Q: I assumed Wondr Health's Wonda began as a quick prototype tuned on real participant records. Was it?**

It was neither a prototype nor built on real records. Wonda, the Claude-powered coaching layer that Wondr Health built with Blank Metal, had an architecture designed for production from day one. The team established its behavior on synthetic data, outside Wondr's systems. Working that way had two effects: real participant health information stayed out of the build, and the process surfaced the modernization work that Wondr's environment would need before production.